# Troubleshooting: unexpected output from a Claude re-ranker

**Applies to:** the Python function `rerank_results` in Level 3 of the Claude Cookbook guide "Retrieval augmented generation" (July 2024). It shows Claude numbered document summaries and asks for the indices of the `k` most relevant ones. The cases below occurred in the guide's recorded run, made with older models (Claude 3 Haiku generating, Claude 3.5 Sonnet judging); the current code names `claude-haiku-5-5`.

The parsing code:

```python
for idx in indices_str.split(","):
    try:
        relevant_indices.append(int(idx.strip()))
    except ValueError:
        continue  # Skip invalid indices
...
relevant_indices = [idx for idx in relevant_indices if idx < len(results)]
reranked_results = [results[idx] for idx in relevant_indices[:k]]
```

**Symptom: the candidate count is below 20.** `retrieve_advanced` requests `initial_k` candidates from the vector database, 20 by default, yet the recorded log often showed fewer, such as 18, 9, 4 and once only 2. Write the re-ranking step so that it works with a short list, and do not assume that the list holds at least `k` items.

**Symptom: the same document appears twice.** With 2 candidates and a request for 3, the re-ranker replied "1, 0, 0". The code checks that indices are integers and below `len(results)`, but it never checks for repeats, so it parsed `[1, 0, 0]` and kept document 0 twice. A line you can add after the range check removes repeats while preserving order:

```python
relevant_indices = list(dict.fromkeys(relevant_indices))
```

**Symptom: spacing varies between replies.** Some replies read "0,2,7" and others "0, 4, 7". No fix is needed here, since splitting on commas and calling `strip()` on each piece handles both forms.